To get a recording bot into a meeting with the Zoom Meeting SDK for Linux, the Zoom plugin's `meeting-sdk/linux` skill supplies four values: `meetingNumber`, `userName`, the password in `psw` and an OBF token (a credential for external meetings) in `app_privilege_token`. They go into a `JoinParam` of type `SDK_UT_WITHOUT_LOGIN`, which is passed to `meeting_service->Join`. Any result other than `SDKERR_SUCCESS` throws `join_failed`.

```cpp
JoinParam join_param;
join_param.userType = SDK_UT_WITHOUT_LOGIN;
auto& params = join_param.param.withoutloginuserJoin;
params.meetingNumber = meeting_number;
params.userName = "Recording Bot";
params.psw = meeting_password.c_str();
params.app_privilege_token = obf_token.c_str();
SDKError join_err = meeting_service->Join(join_param);
if (join_err != SDKERR_SUCCESS) {
    throw std::runtime_error("join_failed");
}
```